Verification through one of Anthropic's programs, such as the Cyber Verification Program, is the condition for using a particular model meant for defensive cybersecurity workflows. An organization that has not been verified cannot get it. A verified team estimating cost or capacity can reuse its Claude Fable 5 numbers, because specifications and pricing are identical. The model offered on these terms is Claude Mythos 5.